**`SUBSCRIPTION_ID` in the Azure role file**

`SUBSCRIPTION_ID` is the placeholder to replace in `iam/azure-key-vault-role.json`, a file in the self-hosted Claude Managed Agents archive. After replacing it, create a custom role from the file, and assign the role on the key vault to the identity that the server runs as. The key vault must use Azure role-based access control and should belong to this deployment alone, because an Azure role applies to an entire key vault and can't be narrowed to the server's name prefix.